**Where do I click to make a Claude Code task that runs in the cloud? I use both the browser and the Desktop app.**

In a browser, open claude.ai/code/routines. In the Desktop app, go to the **Code** tab and click **Scheduled**, which you can find in the sidebar, in its **More** menu, or among the tabs in **Your library**. Then click **New task** or **New** to bring up the **New scheduled task** dialog. You may hit a menu first: choose **Cloud** if the Desktop app offers **Local** and **Cloud**, and choose **Set up manually** if that option appears. If a full page titled **New scheduled task** loads in place of the dialog, fill in that form. Cloud scheduled tasks in Claude Code are in research preview.